`azp` and `appid` are mutually exclusive claims in Microsoft Entra tokens: no single token contains both. The calling identity's client ID is placed in `appid` in a v1.0 token, with no `azp` present. This matters for Workload Identity Federation with the Claude API, because an Anthropic federation rule that matches on a claim absent from the token never passes. A rule with an `azp` match therefore rejects every v1.0 token it evaluates, and a client ID match for such tokens has to use `appid`.